Reports and technical explanations that should read as continuous prose call for detailed formatting guidance in the prompt to a current Claude model. Ask for full paragraphs, limit Markdown mainly to inline code, code blocks and ## or ### headings, and steer away from bold and italics. Allow lists in two cases only: the items are truly discrete and a list suits them best, or the user explicitly wants a list or ranking. These rules can be wrapped in an XML tag named `<avoid_excessive_markdown_and_bullet_points>`. Some models may drop useful structure under rules this tight.